**Q: The directory name is cosmetic, isn't it? Our spare VM runs the staging team's tunnel out of `mcp-tunnel`, and I want to add it as a host for our production MCP tunnel in Claude Enterprise.**

It isn't cosmetic. When a Docker Compose host already runs a tunnel stack from a directory named `mcp-tunnel`, a second install with the same name replaces that stack's containers and can overwrite its files. The staging team would lose their running stack.

Give your install another install name before you run `mkdir -p mcp-tunnel/config && cd mcp-tunnel`, and use that name in place of `mcp-tunnel` in the install's steps and commands.